A hotel group's concierge chat saves each guest's conversation and resumes it on whichever server is free. Some servers call the Claude API through the group's European organization and others through its Asian one. The developer asks whether a saved Claude Opus 5.6 conversation can resume on either.

The model's earlier reasoning won't follow it. Claude Opus 5.6's thinking blocks work only in the account that produced them or in a linked account, and the API drops them elsewhere. On the Claude API, accounts are organizations.

The direct fix is to replay each stored conversation through its original account. The concierge can record which organization started a conversation and route later turns there. If the group needs to move conversations between its own organizations, it should ask its account team about linking them.